An underwriting manager at a home insurer has hundreds of wooded properties to review and too few inspectors to drive to each one. Claude's vision capabilities offer an automated fire risk assessment: the company supplies high-resolution satellite imagery and asks Claude to evaluate:

- Dense, close-packed trees near the residence
- Difficult access routes for emergency vehicles
- Branches overhanging the residence
- Overall tree density and spacing

With Claude on Amazon Bedrock, the Python looks like this:

```python
with open('./images/prop7.png', 'rb') as f:
    image_bytes = f.read()

messages = []

add_user_message(messages, [
    {"image": {"format": "png", "source": {"bytes": image_bytes}}},
    {"text": prompt}
])

response = chat(messages)
```

`add_user_message` and `chat` are helper functions from the Claude Academy course "Claude with Amazon Bedrock". The variable `prompt` should hold detailed, structured analysis steps rather than a simple request for an assessment.